Skill usage results for a Claude Enterprise organization arrive in pages, so a client needs a signal for when it has read everything. A null cursor is that signal, while a string value means another page exists. The cursor is opaque and is returned as `next_page` in the beta Get Skill Usage response from `/v1/organizations/analytics/skills`. The skill rows of the current page are in the `data` array beside it.